**Incident review: overnight batch left gaps after a move to Claude Fable 5.2**

*What happened.* A PHP job that summarizes support tickets through the Claude API was switched to `claude-fable-5-2`. The next morning a few tickets had no summary.

*Diagnosis.* The engineer on call added logging for the stop reason. The affected responses were refusals, meaning that the request had been declined. In the Anthropic PHP SDK such a message has `stopReason` equal to `'refusal'` and carries a structured `stopDetails` object, which the engineer printed:

```php
if ($message->stopReason === 'refusal' && $message->stopDetails !== null) {
    echo $message->stopDetails->category . "\n";
    echo $message->stopDetails->explanation . "\n";
}
```

*Root cause.* The job had never opted in to refusal fallbacks, which hand a refused request to another model. Fallbacks are off until requested, and a refused request without them simply stops. New Claude Fable 5.2 code should carry the server-side `fallbacks` parameter by default, and this job did not.

*Fix.* Server-side fallback is a beta feature with three required parts: the `fallbacks` parameter, the beta header `server-side-fallback-2026-07-01`, and the beta messages call. The fallback model is `claude-opus-4-8`. The job's call became:

```php
$message = $client->beta->messages->create(
    model: 'claude-fable-5-2',
    maxTokens: 16000,
    messages: [['role' => 'user', 'content' => $ticketText]],
    fallbacks: [['model' => 'claude-opus-4-8']],
    betas: ['server-side-fallback-2026-07-01'],
);
```

The header travels in the `betas:` named argument, and `fallbacks:` holds a list of arrays that each have a `'model'` key. The call path also changed, from `$client->messages->create()` to `$client->beta->messages->create()`.

*Follow-up.* The `stopDetails` logging stayed in the job, so that any refused message is recorded with its category and explanation.